A null value in a Claude Tag Slack workspace's `settings` means, in the default response, that the workspace does not set that value and inherits it instead. The default view covers only what is stored on the workspace itself. That response, one workspace with its settings, comes from the Claude API's beta organization endpoint `GET /v1/organizations/claude_tag/slack_workspaces/{id}`, named Get Slack Workspace.